**The Carrefour Plugin for Claude**

Carrefour is a plugin for grocery shopping through Claude. It is listed in the Claude marketplace at claude.com/marketplace/plugins/carrefour, and its listing is written in French. The tagline reads "Faites vos courses rapidement", which means "Do your shopping quickly".

The listing opens with three occasions for using the plugin: "Une idée de recette, un événement à venir, le plein de courses", that is, a recipe idea, an upcoming event and a full grocery shop. In each case the user puts the request to Claude, and in the listing's words, "Carrefour vous répond" ("Carrefour answers you").

Three claims follow, each under a short heading. The first, "Planifiez sans effort" ("Plan without effort"), says the plugin turns an idea into a shopping cart in an instant. The second, "Budget maîtrisé" ("Budget under control"), says users benefit from their Club advantages and build up loyalty credit on every shop. The French verb used there is "cagnottez", and the listing offers both benefits as a way of keeping spending in hand. The third, "Zéro stress" ("Zero stress"), covers the end of the process: the user finalizes the order in one click on the Carrefour.fr website.

Read together, these claims describe shopping that happens in two places. The request and the cart begin with Claude, and the order is completed on Carrefour.fr. All three statements are the listing's own description of the plugin.